A tools developer named Kofi tests a prompt that has Claude on Amazon Bedrock generate Python, JSON and regex snippets. His script confirms that each snippet parses, yet a perfectly valid regex that solved the wrong problem passed without complaint.

The fix is to split the evaluation criteria between two kinds of grader. Claude Academy's Claude with Amazon Bedrock course groups them this way for a code generation prompt:

- **Format** (only Python, JSON or regex, with no explanation) and **valid syntax** work well with a code grader, which checks output programmatically.
- **Task following** (the response directly addresses the user's task with accurate code) is better suited to a model grader, which uses another AI model to assess the output.

The reason is the model grader's flexibility. Kofi keeps his script for the first two criteria and adds a model grader for the third.